**Q: We've already sent two letters in this dispute. Will `/demand-draft` just recycle the earlier wording for the third?**

It is told to echo the earlier letters without repeating them. Where a matter has prior correspondence, the demand-draft skill in the claude-for-legal litigation-legal plugin tells Claude to carry over the key terms: the same characterization of the breach, the same framing of the core obligation and the same name for the transaction. It is not to lift whole sentences. The skill's reasoning is that a letter reading like a copy-paste of the prior one signals that nothing has changed. The new letter should advance the posture with new facts, a new deadline or a new consequence.